After one afternoon of testing, a developer of a wine-pairing feature for a restaurant app was ready to ship whichever setting had the lowest token count and the shortest time. The test had used a sample question about splitting a monolith into microservices, and nobody had looked at the replies.

Two things are missing from that comparison of effort levels. Effort is the Claude API setting, passed in `output_config`, that controls how many tokens Claude spends on a response.

The first gap is the prompt. The microservices question is a placeholder from Anthropic's Python sweep example, and token counts depend on the prompt and the model. The developer should replace it with real requests from the app, such as a diner asking what goes with grilled trout.

The second gap is the answers. Tokens and seconds do not show whether a pairing is any good, so the replies at each level need reading too.